Getting a student started on a written response without handing over the answer is the job of a starter like "One central idea is…" or of a fill-in frame whose blanks fit the student's handwriting. Neither may pre-fill the thing the task is asking for, and both appear as plain text in the place where the student writes. The `k12-lesson-plan-creation` skill, included with Claude for Teachers, calls these aids sentence supports.